**Working in another service from inside a Claude conversation**

Checking off tasks on a project board or filtering analytics data does not have to mean switching away from a chat with Claude. Claude can place an app from the connected service directly in the conversation, ready for clicking, filtering, and editing, whenever a request matches something that service's connector can show. Care is needed, because certain choices in that app change the service right away. A connector that behaves this way is called an interactive connector.